**Access review notes: the `prod-inference` federation rule for the Claude API**

*Subject of review.* A Workload Identity Federation rule that lets an AWS IAM role authenticate to the Claude API with tokens from STS `GetWebIdentityToken`.

```json
{
  "name": "prod-inference",
  "issuer_id": "fdis_...",
  "match": {
    "subject_prefix": "arn:aws:iam::123456789012:role/inference-worker",
    "audience": "https://api.anthropic.com"
  },
  "target": { "type": "service_account", "service_account_id": "svac_..." },
  "workspace_id": "wrkspc_...",
  "oauth_scope": "workspace:developer",
  "token_lifetime_seconds": 600
}
```

*What it grants.* The role `inference-worker` in account `123456789012` maps to one Anthropic service account. The scope is `workspace:developer` and tokens last 600 seconds.

*Referenced resources.* Each ID has the prefix that its field calls for: `fdis_` for the federation issuer in `issuer_id`, `svac_` for the service account in `target.service_account_id`, and `wrkspc_` for the workspace in `workspace_id`.

*Breadth.* The rule names an exact role ARN, which is the recommended default, since a rule should be as specific as the workload allows. A wildcard such as `arn:aws:iam::123456789012:role/*` would send multiple IAM roles to this same service account. Only one role runs this job, so the exact ARN stays.

*Options for tightening.* STS tokens include an `https://sts.amazonaws.com/` claim that holds `aws_account`, `org_id`, `principal_id` and whatever `request_tags` the workload supplied. If the owners want finer control than the role match gives, they can add a Common Expression Language (CEL) `condition` that matches on those values.

*Outcome.* Approved as written.